**How to complete a conference talk submission with an attached slide deck**

A submission form with text boxes, a dropdown, a checkbox and a file field exercises four members of the Claude API's browser use tool (`browser_toolset_20260801`). Your application executes each call in a browser it runs; the tool is not currently available in Claude Managed Agents.

1. **Turn on uploads.** `file_upload` is disabled by default and should stay that way unless a task needs it. This one does:

```json
{
  "type": "browser_toolset_20260801",
  "configs": { "file_upload": { "enabled": true } }
}
```

2. **Collect references.** `read_page` returns the accessibility tree as text and tags each element, for example `[ref_2]`. The input `{"filter": "interactive"}` limits the tree to visible controls. Leaving `filter` out includes every visible element, and `"all"` adds elements beyond the viewport, which helps on a tall form.

3. **Set values directly.** `form_input` addresses an element by reference (a `RefTarget`). Its `value` may be a string, number or boolean. The "needs a projector" checkbox takes `true`; the track dropdown takes either the option's value or its visible text.

4. **Use the keyboard where it fits.** `type` enters its `text` literally wherever focus sits. `key` presses keys instead: `"ctrl+a"` is a chord, `"Backspace Backspace"` is a sequence, and `repeat` (1 to 100, default 1) repeats the press.

5. **Attach the deck.** `file_upload` targets the file input by reference and needs `paths` on the executor's filesystem, `document_ids` that your application staged, or both. A call with neither is invalid, and your code has to catch it because the API does not enforce member inputs.

6. **Pause before consent.** Have a human confirm consequential steps such as accepting terms, and check this before each call.